When a Zoom Video SDK Web app reconnects or a device changes, that event deserves handling as a first-class state transition. The app also has to reconcile its subscribe/unsubscribe transitions across three kinds of stream, namely video, audio and share, and it should use user/session IDs as the keys for participant state. This advice appears in the event and state handling step of the "Video SDK Web 5-Minute Preflight Runbook", which ships in the Zoom plugin for Claude.